Chat messages rank last for authority when Anthropic's enterprise-search plugin handles a policy or decision question, yet recent chat ranks second for a status question. The three orderings are:

```
Factual/policy: Wiki/Official docs > Shared documents > Email announcements > Chat messages
"What happened"/decision: Meeting notes > Thread conclusions > Email confirmations > Chat messages
Status: Task tracker > Recent chat > Status docs > Email updates
```

Which kind of material counts most therefore changes with the type of question. The plugin's search-strategy skill calls this ranking its authority hierarchy.